**Which Claude plugin connects to Addepar, Orion and Wealthbox?**

Eight names appear in Anthropic's list of new connectors for advisors: Zocks, Wealth.com, Wealthbox, Orion, iCapital, Envestnet, Addepar and BlackRock. Anthropic introduces the list with the word "including" and describes the group as connectors to portfolio platforms, planning tools and CRMs, meaning customer relationship management systems. An advisor looking for any of the eight will find it in the plugin called Claude for Financial Advisors.